**Q: If I ask for `always_awake` in a channel that doesn't support it, Claude Tag just falls back to `automatic`, doesn't it?**

No, there is no quiet fallback. The Claude Tag API (beta, for Claude Enterprise organizations only) returns `400` when you send the reply mode `always_awake` or `thread` to a Slack channel where that mode isn't available. The reply mode is the `reply_mode` setting, which controls how Claude takes part in the channel.

One exception exists: when the channel already stores the mode you're sending, its unavailability doesn't cause the `400`. If you want a fallback, write it yourself by handling the `400` and sending `{"type": "automatic"}` or `{"type": "mention_only"}` in a new request.